Model Garden is where Claude models are switched on for a Google Cloud project used by Claude Desktop on 3P with Google Cloud's Agent Platform (formerly Vertex AI). The administrator locates each Claude model intended for deployment and clicks **Enable** on it. Availability differs from region to region, so the models have to be enabled in the region that will be set as `inferenceVertexRegion` in the app's configuration.